Players at a board game café keep asking about one photographed rules card, so the café's Python developer wants to hand Claude the picture once and point to it afterward. The Files API does this in two steps. First, the file is opened in binary mode and uploaded with its name and media type. Second, the upload result's `.id` goes into the image block as `file_id`.

```python
import anthropic

client = anthropic.Anthropic()

with open("vision-example.jpg", "rb") as f:
    file_upload = client.files.upload(file=("vision-example.jpg", f, "image/jpeg"))

message = client.messages.create(
    model="claude-opus-5-6",
    max_tokens=1024,
    messages=[{
        "role": "user",
        "content": [
            {
                "type": "image",
                "source": {"type": "file", "file_id": file_upload.id},
            },
            {"type": "text", "text": "Describe this image."},
        ],
    }],
)
print(message.content)
```

The source type is spelled `"file"`. Amazon Bedrock and Claude Models on Google Cloud (Google managed) do not offer it and take base64 sources only.